Lena is writing tests for a service that configures Plugins in her company's Claude Enterprise organization, and she needs a realistic mock of a successful reply.

Her service calls the Set Plugin Installation Setting endpoint of the Claude Plugins API (`POST /v1/organizations/plugins/{plugin_id}/installation_settings/{target}`). An example 200 response looks like this:

```json
{
  "created_at": "2026-03-14T09:26:53.589793Z",
  "installation_preference": "auto_install",
  "plugin_id": "plugin_01JyHfbRkZvD1gW7oTqXc3Ne",
  "target": {
    "type": "organization"
  },
  "type": "plugin_installation_setting",
  "updated_at": "2026-03-14T09:26:53.589793Z"
}
```

It has six fields: `created_at`, `installation_preference`, `plugin_id`, `target`, `type` and `updated_at`. In the response, `target` is an object rather than the plain string used in the URL, and `type` is `"plugin_installation_setting"`. Lena's tests can compare `plugin_id` and `installation_preference` with what the service sent. The live Plugins API requires Claude Enterprise without HIPAA readiness enabled.